Two weeks into a landscaping design app's beta, the founder asks whether the reasoning of `claude-sonnet-5-6` should be tuned. The developer has changed nothing so far and wants to know what evidence would justify it.

The app uses adaptive thinking on the Claude API, where Claude determines per request whether to think and how long. By default, Claude thinks as much as the request and the model's default effort call for, effort being the main control over how often and how deeply it thinks. That default should stay until the team's own tests show too much or too little thinking.

Signs worth looking for in those tests include:

- Long reasoning on requests that don't need it, such as naming a shrub.
- A fast, shallow answer where care was needed, such as a drainage plan.
- A conversation in which only some turns are hard.